# Four mistaken beliefs about Agent Skills, corrected

Agent Skills are folders of instructions, scripts and reference files that Claude uses inside a code execution environment. New authors can carry assumptions that lead to weaker Skills.

**"Every installed Skill is loaded in full at startup."** Only two frontmatter fields per Skill are pre-loaded. The `name` and `description` from each Skill's YAML frontmatter go into the system prompt. The body of `SKILL.md` and all remaining files stay on the filesystem until Claude fetches them with bash Read tools.

**"A big reference folder wastes context."** A bundled file uses no context tokens before Claude reads it. Full API documentation, extensive examples and large datasets are all reasonable things to include. Concision still matters for `SKILL.md` itself, since every token in it competes with other context once it has been loaded.

**"File names are an internal detail."** Claude navigates the directory, so names should signal content. `form_validation_rules.md` tells Claude what it will find and `doc2.md` does not. Directories should follow domains or features: `reference/finance.md` and `reference/sales.md` support discovery, whereas `docs/file1.md` and `docs/file2.md` hide their subjects.

**"A Skill can install whatever it needs, wherever it runs."** The environment provides a filesystem, bash and code execution, but package limits vary by platform. On claude.ai, a Skill is able to install from npm and PyPI and to pull from GitHub repositories. On the Claude API the environment has no network access, and packages cannot be installed at runtime.